# How to give a dev server a secret in Claude Desktop's Code tab

A dev server that you use with the Code tab of Claude Desktop sometimes needs a secret, such as a key for a payments service. You can supply it without committing it to `launch.json`.

**1. Pick a place for the value.**

* On macOS and Linux, export it in your shell profile:

```bash
export PAYMENTS_API_KEY="your-key"
```

* On Windows, add it to your user or system environment variables.
* On any platform, save it in the local environment editor, provided you can open that editor.

Two other places don't work for this purpose. Dev servers receive nothing that you add to a saved environment (an entry in the environment selector that records where Claude runs) or to `~/.claude/settings.json`.

**2. If you chose the editor, open it.** Use the gear icon on the entry for your own computer, because the gear on a saved environment opens a different form. When the selector sits under the prompt box, hover over the first entry under **Local**, which is your computer. When it sits above the prompt box, hover over **Local** itself. If the selector is under the box and no gear appears, the editor isn't available to you, so use the shell profile or Windows method.

**3. Save the variable.** Type one `KEY=value` pair on each line and click **Save changes**:

```
PAYMENTS_API_KEY=your-key
```

Desktop keeps these values encrypted on your machine. Local sessions also get them, although a value that Desktop sets itself can replace yours.

**4. Restart Desktop.** The restart is required whichever place you picked.